Tomás manages clinical operations for a company planning a generic version of an approved oral drug, and he is asked whether the budget must cover a large efficacy trial. According to Anthropic's clinical-trial-protocol skill (anthropics/healthcare on GitHub), it need not.

The skill says an ANDA (Abbreviated New Drug Application), the application for a generic, requires bioequivalence (BE) studies only. These are a single-dose pharmacokinetic (PK) study and, if applicable, a steady-state PK study. No efficacy or safety trials are needed, because the application relies on data from the Reference Listed Drug (RLD), the approved product that the skill looks up in the Orange Book. The skill's README warns that its protocols are preliminary and do not substitute for biostatistician review or FDA Pre-Submission meetings.